Reasoning produced by Claude Fable 5.2 doesn't travel to every model. It sits in thinking blocks that most models are unable to read, which means a change of model mid-conversation keeps it only for some pairs. Going back to Claude Fable 5.1 discards it silently, without an error. When adopting Claude Fable 5.2, examine every hand-off for this loss, starting with the components that make those hand-offs: routers and fallbacks.